Bea, a DevOps engineer running Claude Code with Claude Opus 4.6, knows that this model has to look at an existing file before replacing it. In one session Claude displayed a deployment script with a shell command and then overwrote it successfully. She had expected an error, since she never saw the dedicated file-reading tool run.

The shell view can count. Claude Code's Write tool requires Claude Opus 4.6, Claude Haiku 4.5, and older models to read an existing file in the current conversation before overwriting it, and some files, such as Jupyter notebooks, need that read on every model. Viewing the file with the Bash tool, which executes shell commands, can also satisfy the requirement. This holds under the same rules that apply to the Edit tool, so Bea shouldn't assume any shell command qualifies.